**Glossary: event vocabulary for Claude Managed Agents over raw HTTP**

The terms below apply to the Claude Managed Agents beta. Requests carry `anthropic-beta: managed-agents-2026-04-01` along with `x-api-key`, `anthropic-version: 2026-10-21` and `Content-Type: application/json`, collected here in a bash array called `HEADERS`.

**`events` array.** The wrapper for whatever a client sends into a session. The body `{"events": [...]}` is POSTed to `/v1/sessions/$SESSION_ID/events`.

**`user.message`.** The event type that delivers a user's message to the session. Its `content` is an array of blocks:

```json
{
  "events": [
    {
      "type": "user.message",
      "content": [{ "type": "text", "text": "Review the auth module for security issues" }]
    }
  ]
}
```

**`event:` and `data:` lines.** The two parts of each item in the server-sent events (SSE) stream. The first names the event type. The second holds JSON in which `type` gives the same name again, so a parser can find the type in either place:

```
event: agent.message
data: {"type":"agent.message","id":"sevt_...","content":[{"type":"text","text":"I'll review..."}],"processed_at":"..."}
```

**`page`.** The query parameter that fetches the next page of results when a client polls for events with a GET, since polled events are paginated:

```bash
curl "https://api.anthropic.com/v1/sessions/$SESSION_ID/events?page=page_abc123" \
  "${HEADERS[@]}"
```

**`requires_action`.** The signal that the session is waiting on the client while the agent's work remains unfinished. The client replies in one of two ways: `user.tool_confirmation` answers a paused tool call, and `user.custom_tool_result` supplies the output of a custom tool that the client's code ran.